# Decision Guide: Which Field of `anthropic_service_accounts` Answers Your Question?

The Anthropic Terraform provider (public beta) offers the `anthropic_service_accounts` data source, which returns service accounts in a list called `items`. This guide matches common questions to the argument or attribute that answers them.

**You want to know an account's org-level role.** Read `organization_role`. Its value is either "admin" or "developer".

**You want to know what an `org:admin` token can do.** Look to the account's roles. According to the provider's description of `organization_role`, a token with `org:admin` scope is limited to what the service account's roles allow. For the rules that grant `org:admin`, go to the Console, where they are managed.

**You want to know who acted on an account.** Choose the attribute that matches the action: `created_by_actor_id` for creation, `updated_by_actor_id` for the last update, or `archived_by_actor_id` for archiving. Each holds the actor's tagged ID, prefixed `user_` or `svac_`.

**You want to know when something happened.** Use `created_at` for the creation time and `updated_at` for the time of the last update.

**You want to know whether an account is archived.** Check `archived_at`. An account with that attribute set is archived.

**You want to control how many accounts come back.** Set the optional Number argument `max_items` to the maximum you want fetched. To fetch all items, either omit the argument or set it to 0. Both blocks below fetch all items:

```hcl
data "anthropic_service_accounts" "unset" {}

data "anthropic_service_accounts" "zero" {
  max_items = 0
}
```